Which of an organization's API keys span every workspace? A script can answer this from the Anthropic Admin API's key list (`/v1/organizations/api_keys`) on API version `2026-10-21`, the default of newer SDK and `ant` CLI releases. It shouldn't look for a `null` `workspace_id`, since that top-level field is no longer returned. It should look at each key's `scope` instead. An all-workspaces key has no `workspace_id` there and carries the type `organization`:

```json
{"scope": {"type": "organization"}}
```